A site reliability engineer tried out a feature over the weekend using his own Anthropic API key and liked it. On Monday he attempted the same setup at work, where Claude was bought through AWS Marketplace, and it wasn't available. He is puzzled because both setups call the Anthropic API.

The feature was Claude Code Channels, which works only with a Claude subscription or the Anthropic Console. It depends on a server-side capability that not every provider exposes. Channels is unavailable on Amazon Bedrock, Claude Platform on AWS, Google Cloud (Anthropic managed), Google Cloud (Google managed), and Microsoft Foundry. His workplace uses Claude Platform on AWS, which counts as its own provider despite calling the Anthropic API. To use Channels, he has to sign in with a claude.ai subscription account or authenticate through the Anthropic Console.